One selection feeds two displays in an eval made with `/claude-api build-eval`. If the owner of a Claude-powered app picks cost and refusals as measurements to track beside output quality, both turn up as columns in the full viewer of the eval report, and both turn up again in the status table of hillclimb, which is used when improving the app against that eval. The shared setting behind the two views is `perf_fields` in `_state.json`.